Aiko teaches an evening programming class and wants to try an Anthropic demo on her laptop before showing it to students. She needs to know which accounts and settings to prepare and what to do in which order.

Entries in claude-code-playground, Anthropic DevRel's GitHub repository of Claude Code setups, skills and demos, follow a README template with a heading called "Run it". It has two parts. **Requirements** come first: accounts, environment variables (with a `.env.example` file if there are any) and anything else needed that is not in the Dependencies table. **Steps** follow as a numbered list.

Because runtime and build dependencies have their own table further down the README, Aiko reads both places to get the full list of what she needs. Entries are provided as-is, with no support and no guarantee that they still work.